A systems administrator at a film studio has Claude run shell commands to sort and convert lists of footage names. Her monitoring script watches for `code_execution_tool_result` blocks and never sees the shell runs.

Bash runs have their own block type in the beta Claude Messages API (`POST /v1/messages`): `bash_code_execution_tool_result`. It has a `tool_use_id` and a `content` field that is either a `bash_code_execution_result` or a `bash_code_execution_tool_result_error`. The result block has `stdout`, `stderr`, a numeric `return_code` and a `content` array of `bash_code_execution_output` blocks, each with a `file_id`. The error object has an `error_code`. Her script needs to match these names, as in this Python on the parsed response:

```python
for block in response["content"]:
    if block["type"] == "bash_code_execution_tool_result":
        c = block["content"]
        if c["type"] == "bash_code_execution_result":
            print(c["return_code"], c["stdout"], c["stderr"])
            print([o["file_id"] for o in c["content"]])
        else:
            print(c["error_code"])
```